Start three separate runs of one agent on Claude Managed Agents (beta) and three workspaces are provisioned, one for each run. A run is called a session, and its workspace is a container. A shell command, a file write or a script launched by the agent executes there. The loop that drives the agent lives elsewhere, on Anthropic's orchestration layer. Only the tools execute in the session's container.